An MCP client waits until a server has declared support for skills before asking it to enumerate them or to return one skill's entry. The declaration is a reliable signal, since any server making it implements both operations. Older clients, built before the extension existed, do not send these requests at all. The operations are `skills/list` and `skills/get`, and the rule comes from SEP-2640, the Model Context Protocol Skills Extension proposal created 2026-04-23.